**`estimated_overage_spend` and `attributed_list_price` are not incremental cost**

`estimated_overage_spend` and `attributed_list_price`, the two monetary fields in the Claude API's Get Skill Usage response (`GET /v1/organizations/analytics/skills`), both measure the requests or messages that involved a skill. Neither one measures the skill's incremental cost, meaning the extra amount caused by the skill itself, because the same request would still have cost something without the skill active. The endpoint is available to organizations on a Claude Enterprise plan and requires an API key with the `read:analytics` scope.